Mei, a QA engineer, has been handed a freshly generated comparison harness for a migration and asked whether the team can simply trust its results. She wants to know how proven the recipe behind it is.

The harness came from the 00b judge-setup prompt in the Claude Code Migration Kit, where a "judge" is the harness that evaluates old and ported code on equal terms. The kit labels this prompt "Designed, not yet dogfooded" and says to treat its output "as a draft to debug, not a verdict to believe."

The kit explains why the prompt exists. Its Runs 1–3 built their judge inside Step 6, which is the late-judge failure the prompt is meant to prevent. In Run 1, the referee shipped two comparator bugs before it could be trusted. Mei should expect to debug the harness before relying on it.